An `authorization_token` is not needed to clone a public GitHub repository into a Claude Managed Agents (beta) session. The token is what enables pushing. With the field absent from the `github_repository` resource, the clone succeeds and the agent can create commits locally, but `git push` fails. This Python SDK resource entry mounts a public repository without a token:

```python
resources = [
    {
        "type": "github_repository",
        "url": "https://github.com/org/repo",
    },
]
```